**Dreams in Claude Managed Agents**

Dreams is a research preview in Claude Managed Agents that requires access and the `dreaming-2026-04-21` header. A dream is an asynchronous job. It reads a memory store (a collection of text documents that persists across sessions) together with 1–100 past session transcripts, and produces a new, reorganized output memory store. The job deduplicates, replaces stale entries and surfaces insights. By default the input store is never modified, so the output can be reviewed or discarded. Dreams help keep stores under their cap of 10,000 memories.